**I've been sending questions through Siri and the Home Screen widget, thinking they wouldn't eat into my Claude limit. Am I right?**

Those do use up your limit. In Claude for iOS on iOS 18 and above, asking Siri to "Ask Claude" goes through the "Ask Claude" intent, which also works from Spotlight search, the Share menu and Shortcuts. Messages sent with that intent count toward your overall usage limit. The Claude widget, with its buttons for a new chat, dictation and the camera, is treated the same way: interactions started from it count toward your usage limit too.